# Specification: a dashboard for prompt cache health

This dashboard aggregates results from cache diagnostics on the Claude API. A request opts in by sending a `diagnostics` object whose `previous_message_id` is the prior response's `id`.

## Input

The collector reads the top-level `diagnostics` key, a sibling of `id`, `content` and `usage` in the response JSON. An abridged response with a diagnosed miss:

```json
{
  "id": "msg_01Xyz...",
  "content": [{ "type": "text", "text": "..." }],
  "usage": {
    "input_tokens": 42,
    "cache_read_input_tokens": 0,
    "cache_creation_input_tokens": 41850,
    "output_tokens": 210
  },
  "diagnostics": {
    "cache_miss_reason": {
      "type": "system_changed",
      "cache_missed_input_tokens": 41850
    }
  }
}
```

## Requirements

1. **Parse three shapes.** The field is `null`, an object with a null `cache_miss_reason`, or an object with a populated one. Each gets its own counter.
2. **Split the `null` counter using request data.** The response is `null` when nothing diverged before the last cache breakpoint, when the request had no `diagnostics` object, and when it sent `previous_message_id: null`. The collector must record what was sent, and only turns with a real ID count as "no divergence".
3. **Exclude pending results from ratios.** `{"cache_miss_reason": null}` means that the comparison was still running at serialization, which can occur on responses that start very quickly. It supports no conclusion, and the operator looks at the following turn.
4. **Label the size panel "estimated".** `cache_missed_input_tokens`, present on the four `*_changed` types, approximates the input tokens after the divergence point. It is useful for ranking misses by lost prefix. Because it comes from byte lengths before tokenization, it must not feed cost reports, and no alert should fire when it differs from or is larger than `usage.input_tokens`.